# Test fixtures for a Compliance API 503 handler (Python)

A handler for Compliance API 503 responses needs two families of tests, because the responses identify themselves in two ways.

Local sessions run on users' machines. Their endpoints return four different 503 bodies under one type, `overloaded_error`, so the message text has to separate them. This is one of the few places in the Compliance API where that is necessary. Messages might be reworded over time, so keep the phrases together in one list.

```python
LOCAL_SESSION_CASES = [
    ("index is temporarily unavailable", "backoff, same page"),
    ("Captured content", "backoff, same page"),
    ("retention overrides", "defer to a later run"),
    ("tags of one or more sessions", "retry-after, backoff, same page"),
]

DELETE_CASES = [  # error.details.error_code, x-should-retry, expected action
    ("deletion_not_run", "true", "backoff"),
    ("deletion_not_run", "false", "stop"),
    ("organization_data_location_unknown", "false", "stop"),
]
```

The first two local cases are the bodies ending in `Try again shortly.` Assert that the retry carries the `page` value that failed, since that request returned no data. The index body is transient, caused by load or a backend condition. The captured content body is only usually transient, so a handler should not retry it without limit.

The tags case means a session's tags cannot be read. Assert that the wait is never shorter than the seconds in `retry-after` and that the cursor does not move.

The delete cases cover project and file deletes in the new projects experience. For `deletion_not_run`, test both header values: `true` calls for exponential backoff against a condition that may last a while, and `false` means a retry returns the same response. `organization_data_location_unknown` needs no `true` row, because its `x-should-retry` header is always `false`.